**What happens when a setup upload is skipped**

A user who does not have a demand letter, seed brief, risk memo, hold template, board memo or case theory memo at hand can say "skip for now" when asked for one. The missing exemplar is then flagged as a gap in the practice profile, to be filled at a later time. Users who do have the document can either paste its contents or give a file path. These exemplars are called seed documents, and this handling is defined by the cold-start-interview skill of the litigation-legal plugin in anthropics/claude-for-legal.